**Which bash tool version should I put in a new Claude API integration, and is there a beta header?**

Use `bash_20250124`, the current version, and send no beta header. The bash tool lets Claude request shell commands that your application runs and reports back on. Every model from Claude Sonnet 3.7 (now retired) onward accepts this version, and that includes all current Claude models. In the Python SDK, the version string goes in the tool's `type` field:

```python
client = anthropic.Anthropic()

response = client.messages.create(
    model="claude-opus-5-6",
    max_tokens=1024,
    tools=[{"type": "bash_20250124", "name": "bash"}],
    messages=[
        {"role": "user", "content": "List all Python files in the current directory."}
    ],
)
```

This is the ordinary `client.messages.create` call, and the tool's `name` has to be `bash`.